A test that replays what a Claude Managed Agents client sees at the spending cap should move from the narrowest scope to the widest. It begins with one idle notice per pausing thread, follows with a snapshot of cumulative usage and tracked list cost for the session, and ends with the session itself going idle. On the stream those are `session.thread_status_idle`, then `session.usage`, then `session.status_idle` with `stop_reason: budget_reached`, and nothing comes between the last two.